**I've got a workspace key that works fine for my app. I figured an API key is an API key, so can I reuse it to fetch Claude Code analytics?**

No. The Claude Code Analytics API (`/v1/organizations/usage_report/claude_code`) doesn't work with any key scoped to a single workspace, and workspace keys fall in that group. The endpoint is part of the Admin API on the Claude API and requires Admin API credentials.

Switch to a Console Admin API key, an access token with the `org:admin` scope, or a personal or service account key whose scope is the organization. If you choose a personal or service account key, remember that it carries the permissions of its user or service account.